An event-catering app keeps its configuration in one flat `config/` folder. After `ant apply .`, `config/environment_staging.md` was picked up, but `config/vault_suppliers.yaml` was skipped, and the developer can't see why.

While walking a directory, `ant apply` (the `ant` CLI command that creates Claude API resources from files) takes each file's kind from the first rule that matches:

1. A top-level `type` field.
2. The directory the file is directly in: `agents/`, `environments/`, `memory_stores/`, `deployments/` or `vaults/`.
3. A file name that starts with the kind.

The environment matched the third rule. Vaults are excluded from that rule, because other tools name their secrets files `vault.yml`. The developer either moves the file into `vaults/` or declares its type:

```yaml
type: vault
display_name: Supplier credentials
```

Vault files need CLI version 1.34.0 or later.